The **Who can link** setting of a Linked billing app decides whose organizations may be connected to it and billed for its requests. Linked billing is part of Claude Platform OAuth, which is in beta. Before the app goes live, the setting reads **Test users only** and the developer can't edit it, so only people on the app's **Test users** list can link. When the Claude Console shows the app's status as **Active**, any eligible customer can link.